An agent on Lucía's team behaves oddly at startup, and the tidy log shows only Claude's sentences and tool names. As the QA engineer on the ticket, she wants to see what happens before those first lines appear.

The tidy log exists because the script filters the messages that the Claude Agent SDK's `query` function yields. Without filtering, the stream shows raw message objects, including system initialization and internal state. That view is useful for debugging and noisy otherwise. Lucía temporarily prints every message in the Python SDK:

```python
import asyncio
from claude_agent_sdk import query, ClaudeAgentOptions


async def main():
    async for message in query(
        prompt="Review utils.py for bugs that would cause crashes. Fix any issues you find.",
        options=ClaudeAgentOptions(
            allowed_tools=["Read", "Glob"], permission_mode="acceptEdits"
        ),
    ):
        print(message)  # Unfiltered


asyncio.run(main())
```

Once the ticket is closed, she restores the checks for `AssistantMessage` and `ResultMessage` so that ordinary runs print only human-readable output.